# Learning the compaction model lists by subtraction

Three platforms list compaction (automatic summarization of older context, in beta) for both the Messages API and Managed Agents. Their lists are easier to remember as one full list and two reductions of it.

## Start with the Claude API

Both products on the Claude API list these models:

- **Opus:** Claude Opus 5.6, 5.5, 5, 4.8, 4.7 and 4.6
- **Sonnet:** Claude Sonnet 5.6, 5.5, 5 and 4.6
- **Haiku:** Claude Haiku 5.5
- **Fable:** Claude Fable 5.2, 5.1 and 5
- **Mythos:** Claude Mythos 5.2, 5.1 and 5, plus Claude Mythos Preview

Managed Agents has one extra entry, Claude Haiku 4.5.

## Remove one model for Google Cloud

Taking away Claude Mythos Preview, which only the Claude API lists, gives the coverage of Claude Models on Google Cloud (Anthropic managed). Claude Mythos 5.2, 5.1 and 5 remain, for the Messages API and for Managed Agents.

## Remove a family for AWS

Dropping the whole Mythos line gives the coverage of Claude Platform on AWS, which lists no Claude Mythos model for either product.

## What survives both subtractions

The Opus, Sonnet, Haiku and Fable rows are identical on all three platforms, and the Haiku 4.5 addition for Managed Agents holds on each of them.

## Try it

A project uses Claude Fable 5.2 for one agent and Claude Mythos 5.1 for another, both in Managed Agents. The Fable 5.2 agent has compaction listed on all three platforms. The Mythos 5.1 agent has it on the Claude API and the Anthropic-managed Google Cloud offering, but not on Claude Platform on AWS.